The settings screen of an off-the-shelf note-taking program has a single box for connecting to Claude, and that box accepts only a pasted key. A genealogy researcher who scripts his own workflow wants the program to summarize his interview notes, and he wonders whether a key is the right way to authenticate.

In this case it is. Claude Platform treats the Developer API key as the fallback credential. The first two choices depend on where code runs: sign in with the `ant` CLI on your own machine, and use Workload Identity Federation in CI or on a server with an identity provider. A Developer API key is meant for places where neither of those works, and a tool that needs a key is one such place. The researcher gets a key at `https://platform.claude.com/keys/api-keys` for this program, and his own laptop scripts still use CLI sign-in.